Writing a small cache for his desktop Model Context Protocol (MCP) client, Tomás is unsure when a stored prompt list expires. Does the countdown begin when he sent the request, or when the server built the answer?

Neither. MCP proposal SEP-2549 (created 2026-04-09, Final) starts the clock at receipt. The server supplies `ttlMs`, a freshness lifetime in milliseconds. The client records its own local time when the response arrives, called `t_received`, and SHOULD consider the response fresh while this holds:

```
now < t_received + ttlMs
```

A `prompts/list` result carrying `ttlMs: 60000` is thus fresh for one minute after it reaches his client. When that period ends the response is stale, and the client SHOULD re-fetch on next access, meaning the next time it needs the prompts. SEP-2549 is preserved as the accepted design, and later protocol changes appear only in the current MCP specification.